# How to publish a Client ID Metadata Document for an MCP client

A Client ID Metadata Document (CIMD) lets an MCP client identify itself to an OAuth authorization server that it has no prior relationship with. These steps suit a native client that has no secret.

**1. Pick the URL.** It becomes the `client_id`. The scheme must be `https`, and a path such as `/oauth/client-metadata.json` is required.

**2. Host the JSON document at that URL.**

```json
{
  "client_id": "https://app.example.com/oauth/client-metadata.json",
  "client_name": "Example MCP Client",
  "redirect_uris": ["http://127.0.0.1:8090/callback"],
  "application_type": "native",
  "grant_types": ["authorization_code", "refresh_token"],
  "response_types": ["code"],
  "token_endpoint_auth_method": "none"
}
```

The minimum contents are `client_id`, `client_name` and `redirect_uris`. The `client_id` value has to be an exact match for the URL. The authorization server retrieves and validates the document when it receives an authorization request.

**3. Read the authorization server's metadata.** Support appears as `"client_id_metadata_document_supported": true`. Some products require an administrator to enable CIMD or to list the accepted client domains. A client without a secret is a public client. The authorization server must accept such clients, and `token_endpoint_auth_methods_supported` should contain `none`. It must also rotate refresh tokens for them, and access tokens should be short-lived, since a stolen one works until it expires.

**4. Test locally.** Keycloak offers experimental support for CIMD and resource indicators when started with `--features=cimd,resource-indicators`. Create a client policy for CIMD, and add the MCP server's URL to its resource indicator allow list.

**5. Reuse the ID.** One CIMD client ID works with every authorization server that supports CIMD, so no new registration is needed when an MCP server switches authorization servers.